**Using `asyncio.to_thread` inside a `@beta_async_tool` function**

`asyncio.to_thread` is where blocking work belongs when a Python program uses the Claude Managed Agents session tool runner. The no-blocking rule covers two places: the async custom tools given to the runner, and the developer's approval function that decides allow or deny for paused calls.

```python
import asyncio
from anthropic import beta_async_tool

def run_suite(test_path: str) -> str:
    ...  # synchronous, blocking work

@beta_async_tool
async def run_tests(test_path: str) -> str:
    return await asyncio.to_thread(run_suite, test_path)
```